Two conditions determine whether an observability platform is sent the spans of a given Messages API request or Managed Agents session. Its telemetry destination has to be enabled, and its coverage has to include the place where the activity ran. Every destination meeting both conditions gets the spans from the Claude API, however many there are. The place in question is the workspace of the request or session.